**Q: Our organization owns a few plugins, and I've just been asked to manage who each one is for through the Claude API. Where do I even start?**

Start with the Installation Settings resource in the organization part of the Claude API. An organization-owned Plugin's installation settings say which members the Plugin is for. The resource has three endpoints, all under `/v1/organizations/plugins/{plugin_id}/installation_settings`:

```
GET    /v1/organizations/plugins/{plugin_id}/installation_settings
POST   /v1/organizations/plugins/{plugin_id}/installation_settings/{target}
DELETE /v1/organizations/plugins/{plugin_id}/installation_settings/{target}
```

The first, List Plugin Installation Settings, shows the settings a Plugin has. The second, Set Plugin Installation Setting, sets or changes one. The third, Remove Plugin Installation Setting, removes one. Setting and removing each apply either to the whole organization or to one RBAC Group.